# State machine specification: queued file IDs after a Compliance API 404

This specification defines how a download queue moves an ID after Anthropic's Compliance API answers 404 `not_found_error`.

**State `FAILED`.** Transitions depend on the ID's origin, not on message text. Generated-file endpoints alone have several wordings: `Generated file not found` (metadata), `Generated file content not found` or `File content not found` (content), and `File not found` or `Chat conversation not found` (either). Endpoint, ID form and the missing piece determine which appears; the fix does not change.

- IDs from `generated_files`, and `claude_gen_file_...` or `claude_artifact_version_...` IDs, go to `LOOKUP_CHAT`.
- Other `claude_file_...` IDs go to `RECONCILE_FILE`.

**State `LOOKUP_CHAT`.** Call Get chat messages for the originating chat and take the first matching transition:

1. `deleted_at` is set, or a `claude_chat_deleted` activity names the chat: go to `DROPPED`.
2. The lookup returns 404: go to `CHAT_MISSING`.
3. The chat is not deleted: go to `CHECK_ARRAYS`.

**State `CHECK_ARRAYS`.** Search the `generated_files` and `artifacts` arrays on the chat's messages. A file that is no longer listed might have been deleted on its own.

**State `CHAT_MISSING`.** Confirm the chat ID against a recent `claude_chat_created` or `claude_chat_viewed` activity. A recent activity with a read that still fails leaves three explanations: a hard delete through the API, retention-policy removal, or an organization that the calling key cannot read. Because of the third, this state must not label the chat as deleted.

**State `RECONCILE_FILE`.** Match the ID to recent `claude_file_uploaded` or `claude_file_deleted` activities. Once a file is deleted its content cannot be fetched, but the Activity Feed keeps its records for the 6-year retention window.